**The Zoom plugin's Android Video SDK reference map sends you to developers.zoom.us for everything, including the API index. Right?**

Only for half of it. The Android reference map in the video-sdk skill of the partner-built Zoom plugin for Claude, in Anthropic's knowledge-work-plugins repository on GitHub, gives two documentation anchors, and they sit on different hosts. For getting started and integration with the Zoom Video SDK on Android, it links to https://developers.zoom.us/docs/video-sdk/android/. For the API surface index, it links to a marketplacefront.zoom.us address instead: https://marketplacefront.zoom.us/sdk/custom/android/index.html. Use the first URL when you are starting an integration and the second when you want to look up the API surface.